**Clickable sheet references in the Claude for Excel sidebar**

Sheet references in the Claude for Excel sidebar can be clicked. When Claude flags a cell such as Triangles!K47, clicking that reference makes Excel jump to the cell. Claude Academy's reserve review workflow advises users to look at the formula there, and at the pattern of the cells around it, before agreeing to change anything.